**Benchmarking Claude Opus 5.5 against Claude Sonnet 5.5 and Claude Fable 5.2, effort left unset on all three. Same effort level across the board, right?**

It isn't the same, because the default effort depends on the model. Effort is the setting on the Claude Platform that trades cost for intelligence, and these three models start from these defaults:

- Claude Opus 5.5: `medium`
- Claude Sonnet 5.5: `high`
- Claude Fable 5.2: `high` on the Messages API

With nothing set, your test compares Claude Opus 5.5 at `medium` with the other two models at `high`. That is a valid comparison of defaults, but it isn't a comparison at one effort level. To hold effort constant, choose the same level for each model yourself.